To preview an invoice while Claude is still filling it in through a tool, a freelancer billing app closes dangling quotes and braces with home-made string tricks. The tricks break on nested line items.

Streamed tool input in the Messages API comes as partial JSON strings in `input_json_delta` events, and two ready-made routes exist for parsing it. One is a library that does partial JSON parsing, such as Pydantic. The other is the streaming helpers in the Anthropic SDKs.

For a live preview, the language matters. In the Python and TypeScript SDKs, the helpers also give access to the parsed `input` incrementally, as it streams, so the app can render from parsed values. By default the API buffers each key and value until it is complete, so the preview might still pause between fields.